The webhook Secret Token is a credential of the Zoom Chatbot API that is used to verify webhook signatures. It is found in the app's settings at Features → Team Chat Subscriptions → Secret Token. The Environment Setup guide in the Zoom plugin's team-chat skill, part of Anthropic's knowledge-work-plugins repository, marks it as required for the Chatbot API only; the user-level Team Chat API does not need it.